To let a Model Context Protocol (MCP) tool's argument schema carry arbitrary JSON Schema keywords, the old TypeScript shape had to be replaced. That shape named only three fields:

```typescript
{ type: "object"; properties?: { [key: string]: object }; required?: string[]; }
```

An index signature and an optional `$schema` took the place of `properties` and `required`, with `type: "object"` retained:

```typescript
inputSchema: { $schema?: string; type: "object"; [key: string]: unknown; };
```

This is the `inputSchema` definition in SEP-2106, a Final proposal created on 2026-01-06. Changes made after its finalization appear in the current MCP specification and changelog rather than in the proposal.